Replay Theater, the Claude Code mod (plugin with hooks) for stepping through the last turn's file edits, was built with Claude in Claude Code. Claude Sonnet 5 was the model used for its test runs and for the screenshots in its README. The finished mod does not call a model itself. It is published in the anthropics/claude-code-playground GitHub repository.